Hyosup Bae, Director and Head of Build Center at LG CNS, described the return on the company's Claude Code migration of a construction company's project management system this way: "The ROI is not simply that we did it faster. The ROI is that we made a previously difficult-to-start project possible." Anthropic's case study says Claude made viable the modernizations that customers had deferred for years because of cost, risk and specialist shortages.